**Jurisdiction research in a termination review**

The termination-review skill belongs to the employment-legal plugin in Anthropic's claude-for-legal repository. It does not store jurisdiction-specific rules. Step 3 of its workflow directs Claude to research four areas for the employee's jurisdiction before the termination plan is finalized, citing primary sources and verifying that each one is current.

The first area is final-pay timing. The skill notes that this varies widely by state and often turns on whether the employee was terminated or resigned, and the research has to cover any waiting-time or late-pay penalties. The second is payout of accrued paid time off (PTO): Claude is to find out whether the jurisdiction requires it and how the rule interacts with accrual-cap or use-it-or-lose-it policies.

Required notices form the third area. These are the jurisdiction-specific notices due at termination, and the skill's examples are state unemployment notices, continuation-coverage notices beyond federal COBRA, and benefits continuation. The fourth, mass-layoff and plant-closing notices, matters when the termination is part of a larger reduction. In that case Claude researches the federal WARN Act along with any state "mini-WARN" law or local ordinance that may apply, since coverage thresholds and notice periods differ among them.

All of this work rests on a stated jurisdiction assumption. The review takes the employee's jurisdiction as given in Step 1, where the basic facts are collected, together with any defaults from the Jurisdictional footprint in the plugin's configuration file, `~/.claude/plugins/config/claude-for-legal/employment-legal/CLAUDE.md`. Employment rules, final-pay timing, release requirements and notice obligations vary materially from one jurisdiction to another. The analysis may therefore not apply as written if the employee works in a different state or country, or if choice of law is contested.